A graduate student in digital humanities has run the Python notebook from the Claude Cookbook guide "Knowledge graph construction with Claude" (published March 23, 2026) and has been judging the extracted entities by eye. She wants a fixed answer key to score against.

The guide ships one. `sample_triples.json` is a small hand-labeled gold set covering two articles, and `alias_map.json` maps name variants to the gold names. The notebook expects the kernel to start in `capabilities/knowledge_graph/` and reads both files from `data/`. When that directory is missing, as it is when the kernel starts from the repo root, it falls back to `capabilities/knowledge_graph/data`.

```python
import json
from pathlib import Path

data_dir = Path("data")
if not data_dir.exists():
    data_dir = Path("capabilities/knowledge_graph/data")

with open(data_dir / "sample_triples.json", encoding="utf-8") as f:
    gold = json.load(f)
with open(data_dir / "alias_map.json", encoding="utf-8") as f:
    ALIASES = json.load(f)
```